# Design note: record the error message as well as the error type

A client for self-hosted Claude Managed Agents that logs only an error's type loses information that its operators need. Two session errors show why.

## One type, two causes

`tool_use_limit_reached_error` can mean that the primary thread hit its fixed limit of 500 tool-calling replies in a row without an answer from a worker (the process that runs tools such as `bash`) or a client. It can also mean that replies ran out of room in the middle of a tool call. The second cause is identified by a message that starts with `This turn stopped because 5 model responses`, and the remedy is to request the work in smaller pieces.

Sending a `user.message` continues the turn. If our client does that without a person involved, every session it manages must have a session budget. Otherwise nothing bounds the amount that the session spends.

## One cause, two wordings

After a rollback to release 0.16.x or earlier, a session that the newer release served may fail on every turn with `model_request_failed_error`. A text match must account for the model provider:

| Provider | Message text |
|---|---|
| Claude API | `The block is bound to a different conversation` |
| Other providers | `the model request failed with status 400` |

## Decisions

1. Store type and message together.
2. Enable auto-continue only for sessions with a budget.
3. After such a rollback, move users of a failing session to a new session. Mark the old one as resumable after the next upgrade when it shows the every-turn `model_request_failed_error`, and as ended when it shows `unknown_error`.